**Q: I've built lots of alerting on top of REST endpoints. I want a page-out the moment Claude Code usage spikes, so I plan to hit the analytics endpoint every minute. Good idea?**

That endpoint won't give you what you need. The Claude Code Analytics API provides daily aggregated metrics only and cannot return real-time metrics. Each request covers one UTC day, and responses leave out anything newer than 1 hour, so frequent polling never reveals a spike as it happens. For real-time monitoring of Claude Code, consider the OpenTelemetry integration, covered at https://code.claude.com/docs/en/monitoring-usage, which is meant for custom metrics and alerting. The Claude Code Analytics API still fits daily reports, dashboards, and cost analysis.